A franchise group runs twelve gyms, each with its own Zoom subaccount. Ravi, the group's IT coordinator, wants a central tool that fetches voice messages left at any gym, downloads the audio and clears old ones.

The permission that matches is `phone_voicemail:master`. It is one of Zoom's classic OAuth scopes, the named permissions that an app holds, and it appears in `classic-scopes.md`, a reference file in the Zoom plugin of Anthropic's `knowledge-work-plugins` repository. The description reads "View and manage subaccounts' call voicemails".

Six APIs are associated with it. Ravi's tool can retrieve messages with Get account voicemails, Get user's voicemails, Get voicemail details and Get user voicemail details from a call log. It can save audio with Download a phone voicemail and clear messages with Delete a voicemail. Update Voicemail Read Status, which the voicemail write scopes list, is absent from this scope's list.